The accessibility-review skill belongs to the Design plugin in Anthropic's knowledge-work-plugins GitHub repository, at `design/skills/accessibility-review/SKILL.md`. It runs an accessibility audit of a design or page against the WCAG 2.1 AA standard. Its usage line is:

```
/accessibility-review $ARGUMENTS
```

The argument identifies what should be audited and can be a Figma URL, an ordinary URL or a written description of the design.